**Design note: result handling in a market-research agent**

*Context.* Our agent on the Claude API combines four tools. Two are ours: `lookup_customer`, which is fast, and `build_export`, an async tool whose calls can be slow. The other two are server-side tools, meaning that they run on Anthropic's infrastructure:

```json
[
  { "type": "web_search_20260318", "name": "web_search" },
  { "type": "code_execution_20260120", "name": "code_execution" }
]
```

*Decision 1: no executor for code.* Code execution lets Claude run code in a secure, sandboxed container. We include the definition above and execute nothing on our side, so our dispatcher contains handlers only for `lookup_customer` and `build_export`.

*Decision 2: one results message per response.* Claude can ask for several tools at once, for example a customer lookup and an export together. The dispatcher handles all of those calls before continuing and returns their `tool_result` entries together in a single `user` message.

*Decision 3: slow calls keep their place in that message.* With async tools, a slow call is represented in the results message by a running result. When `build_export` is still working, the message therefore contains the finished lookup plus a running result for the export, and the export's outcome follows in a later message. Our conversation store has to allow for that later delivery.

*Decision 4: budget.* Code execution is free when it is used with the web search or web fetch tools, which covers this agent. A planned variant without web tools falls under the regular pricing instead: 1,550 free hours per month, counted per organization, and $0.05 per hour beyond that. Because the allowance belongs to the organization, other projects' usage counts toward the same 1,550 hours.